Memory use on a database cluster seems to be creeping upward, and the administrator responsible wants to check the numbers and find out whether any alert is watching them. Her measurements and alert rules are kept in Datadog.

Claude's marketplace lists a Datadog connector with tools for exactly these two kinds of data. A metric is a numeric measurement tracked over time, and the connector has three metric tools: `get_datadog_metric`, `search_datadog_metrics` and `get_datadog_metric_context`. A monitor is the Datadog rule that watches data and raises alerts, and the connector has one monitor tool, `search_datadog_monitors`. After adding the connector to Claude, she can put her questions about memory and alerting in natural language, since the connector is built to analyze and investigate Datadog telemetry that way.